**What Claude needs to read tool references in a conversation**

By the time a developer returns a function's output through the Claude API, the conversation history refers to a tool: Claude's request to call it is there, and so is the result. Claude has to make sense of those references to write its answer. Another tool call is unlikely at this stage, which can make the tool's definition seem unnecessary, but it should still be sent. That definition, the tool schema, is what lets Claude understand the references, so the follow-up request includes it.